# How to print a timeline of organization events from the Compliance API

This Python function turns activities from the `data` array of GET `/v1/compliance/activities`, the Compliance API activity feed, into readable timeline lines.

1. **Rely on the shared fields.** Organization-level activities such as `org_creation_blocked`, `org_data_export_started`, `org_data_residency_updated`, `org_deletion_requested` and `org_directory_resync_started` each include an `actor`, which can be an APIActor, UserActor, UnauthenticatedUserActor or another actor kind. Their `type`, `id`, `created_at`, `organization_id` and `organization_uuid` fields are optional, so read them with `.get()`.
2. **Check `reason` before describing `org_creation_blocked`.** Despite its name, this type covers both directions. Its optional `reason` is "blocked" when the organization started stopping users whose email address is at one of its verified domains from creating new organizations, and "unblocked" when that restriction ended.
3. **Word the two deletion types differently.** `org_deletion_requested` is a request to delete the organization, whereas `org_deleted_via_bulk` reports an organization deleted by a bulk operation.
4. **Describe `org_data_export_accessed` as a retrieval.** It means that a data export file was accessed or downloaded via a signed URL.

```python
TEXT = {
    "org_deletion_requested": "organization deletion requested",
    "org_deleted_via_bulk": "organization deleted via bulk operation",
    "org_data_export_accessed": "export file accessed via signed URL",
}

def timeline_line(activity):
    kind = activity.get("type")
    if kind == "org_creation_blocked":
        text = f"organization creation: {activity.get('reason') or 'no reason recorded'}"
    else:
        text = TEXT.get(kind, kind)
    return f"{activity.get('created_at')} {activity.get('organization_uuid')} {text}"
```

Types without an entry in `TEXT` print under their own name.